An automated test for a farm irrigation agent fails now and then. It asserts that every sensor query is preceded by a filled-in note, and sometimes there is none, or the remark shows up as ordinary text. The request is correct: Messages API, `claude-opus-5-5`, `thinking.display` set to `"updates"`, and the `thinking-display-updates-2026-08-18` beta that this beta setting requires. The assertion is what's wrong. Progress updates, the short notes in thinking blocks between tool calls, aren't guaranteed for each call. Claude Opus 5.5 can skip one, or it can write a short remark as a text block instead. The app and its tests must accept both cases: a tool call with no note before it, and a text block that appears mid-task. To get more updates, say in the system prompt when you want them.